A call to Remove Plugin Installation Setting in the Claude API's Plugins API (Claude Enterprise organizations only) counts as one of the Plugin's installation-setting writes. Send all of those writes for a Plugin one at a time. If several reach the server for the same Plugin at the same time, it handles them one after another and can answer some with status `503` and `x-should-retry: true` instead of applying them.